Priya, a data analyst, opened a fresh Python notebook to try answering questions from a vector database with Claude. She had a Claude API key ready and assumed it was all she needed.

For the approach in the Claude Cookbook's February 2024 notebook "Retrieval-augmented generation using Pinecone," she needs three keys, one for each service involved: a Claude API key, a free Pinecone API key for the vector database, and a free Voyage AI API key for the embeddings. The setup installs four libraries and stores the keys in variables:

```python
%pip install anthropic datasets pinecone-client voyageai

# Insert your API keys here
ANTHROPIC_API_KEY = "<YOUR_ANTHROPIC_API_KEY>"
PINECONE_API_KEY = "<YOUR_PINECONE_API_KEY>"
VOYAGE_API_KEY = "<YOUR_VOYAGE_API_KEY>"
```

Priya signs up for the Pinecone and Voyage AI keys, replaces the three placeholders, and can then move on to loading data.